Reviewing a colleague's workflow, a biostatistician asks whether the enrollment number in a generated protocol comes from a calculation, and at what point that calculation happens.

In the clinical-trial-protocol skill from Anthropic's anthropics/healthcare GitHub repository, Step 4 tells Claude to perform the sample size calculation before generating Section 9. Claude asks the user for statistical parameters and runs `scripts/sample_size_calculator.py`. For an endpoint measured as a mean change, the call has this form:

```bash
python scripts/sample_size_calculator.py \
  --type continuous \
  --effect-size [user provided value] \
  --std-dev [user provided value] \
  --alpha [user provided or 0.05] \
  --power [user provided or 0.80] \
  --dropout [user provided or 0.15] \
  --design [superiority or noninferiority] \
  --output waypoints/02_sample_size_calculation.json
```

The calculation comes first because its results go into Section 9.2 (Sample Size Determination). The skill's README adds that generated protocols do not substitute for professional biostatistician review.